**Found a value starting with `estrg_` in a teammate's handoff notes. What is it, and can I toss it?**

Hold on to it. The `estrg_` prefix marks the ID of an External Storage, which is Anthropic's record of a bucket used for customer-owned storage in Enterprise Frontier Safeguards (EFS, in beta). A full ID looks like `estrg_01SDCCSbTxrXDpWc1phhtcfK`. The Admin API returns it in the `id` field when someone registers an Amazon S3 bucket, and the Python SDK exposes it as `storage.id` on the object returned by `client.beta.organization.external_storage.create(...)`. Later steps of the setup use this ID, so store it where the rest of your EFS scripts can read it.